Beekeepers sent a hive-management app everything from "when do I add a feeder?" to multi-week puzzles about a failing colony. The first type called for an immediate reply, and the second for visible, careful reasoning. The developer assumed this meant integrating two different models.

Claude Sonnet 3.7, launched on February 24, 2025, covered both with a single model. It could produce near-instant responses or show its extended thinking step by step, which Anthropic summed up as "One model, two ways to think." The feeder question could get the near-instant response, and the failing-colony case could use extended thinking.

More options came three months later. On May 22, 2025, Anthropic launched Claude Opus 4 and Claude Sonnet 4, both with extended thinking capabilities. By default, those Claude 4 models returned a summary of their thinking process.